**Zoom GraphQL API endpoint and playground**

The Zoom GraphQL API, Zoom's beta alternative to its REST API, has two addresses that the Zoom plugin's GraphQL reference lists among its key URLs. The API endpoint, where queries and mutations are sent, is `https://api.zoom.us/graphql`. The GraphQL playground is at https://nws.zoom.us/graphql/playground. The two are on different hosts, `api.zoom.us` and `nws.zoom.us`. The Zoom plugin is partner-built and lives in Anthropic's knowledge-work-plugins GitHub repository.